**Writing a paging loop that keeps its filters**

A loop that sends `include_unset=true` on its first request and only the token afterward will fail with 400 Bad Request on the Claude Compliance API user preferences endpoint (beta, for Claude Enterprise organizations only). Each request in the sequence has to repeat the same `include_unset` and `user_ids[]` values. Pages are sized for 20 results unless a different size is requested, and 100 is the ceiling. That size is set with `limit`, while the position in the list is set by returning the `next_page` token, unmodified, in the `page` query parameter.